Seasonal repricing at a garden-center chain touches hundreds of product records in one pass. Today Claude reads a spreadsheet and writes the new prices immediately, so a mistyped product code would surface only afterward.

The procedure is an Agent Skill, a `SKILL.md` file with helper scripts that Claude runs. An effective Skill includes validation or verification steps for critical operations and feedback loops for quality-critical tasks. The plan-validate-execute pattern fits batch operations and destructive changes like this one: analyze, create a plan file, validate the plan, execute, verify.

In practice, Claude first writes the intended updates to `changes.json`, and a script checks that file before any record is altered. The script's error messages should be specific, for example naming the unknown code and listing valid ones, which helps Claude fix the issue. Claude can revise the plan without touching the originals, then apply the changes and verify the result.